A research agent at Tomás's translation agency runs every night, and he wants to set one ceiling of $50 on everything it spends this month.

Claude Managed Agents has no such setting on the agent, because its spend caps are per session. A session is one running instance of an agent, and a session `budget` is a hard cap on that one session's list cost. The amount is given in cents, so "500" means $5. A scheduled deployment, which starts sessions on a cron schedule, applies its `budget` to each run separately, so thirty nightly runs each get the full amount. No cumulative per-agent or per-deployment cap exists.

Tomás can limit each night's run with the deployment's `budget`. For a broader ceiling, the organization and workspace spend limits set in the Console still apply on top.